**The shares endpoint tells me who has access to a member's plugin. How do I find out when a share was given or taken back?**

Look on the Compliance API Activity Feed. In Claude Enterprise, a share is a member giving others access to their own plugin. When one is given in claude.ai, the feed shows `role_assignment_granted`. When one is withdrawn there, the feed shows `role_assignment_revoked`.

The Plugins API side is read-only, with a single endpoint for shares:

```
GET /v1/organizations/plugins/{plugin_id}/shares
```

Use that endpoint to read who the plugin is shared with, and use the two role assignment events to follow grants and withdrawals.